**`printf '%b'` in Claude Code status line scripts**

`printf '%b'` handles escape sequences more reliably than `echo -e` in a Claude Code status line script, the shell script whose output fills the bar at the bottom of the interface. Switch to it if escape sequences appear as literal text like `\e]8;;`. Here `text` is a shell variable holding the string with escape sequences:

```bash
printf '%b' "$text"
```